Thirty minutes is too short an expiry for a file uploaded to the Claude Files API, and 120 days is too long. The permitted span starts at 1 hour (3,600 seconds) and ends at 90 days (7,776,000 seconds), written as a whole number. The maximum, in Python with Anthropic SDK 0.124.0 or later:

```python
import anthropic
from pathlib import Path

client = anthropic.Anthropic()
longest = client.files.upload(file=Path("guide.pdf"), expires_in_seconds=7776000)
```

The parameter bound by this range is `expires_in_seconds`.